The owner of a roastery wants a ranking of his best sellers before he plans next quarter. The danger is that he takes a ranking of one small line as a verdict on the whole company.

Trap 5 of the QuickBooks report traps file in Anthropic's Small Business plugin sets the order of work for skills. Before reasoning from any product breakdown, a skill totals it and compares that total against income for the same period. If the breakdown covers materially less than the profit-and-loss report (P&L), the skill states the share it covers before its first conclusion. The file gives model wording:

> *"Product-level detail covers USD 36,588 of the quarter's USD 971,794 — about 4%. These rankings describe the wholesale line only, not the business."*

The check is needed because revenue booked without product detail is missing from product views, and the payload does not say so.